Estimating what cached input will cost requires knowing which Claude model serves the request, because three different rates exist. The 10% rate, measured against the base input price, covers models outside two groups. A 5% rate belongs to Claude Sonnet 5.5, Claude Sonnet 5.6, Claude Opus 5.5, and Claude Opus 5.6. The lowest rate, 2.5%, goes with Claude Mythos 5.1, Claude Fable 5.1, Claude Mythos 5.2, and Claude Fable 5.2. These percentages are the cache read prices of prompt caching.